First an admin accepts the terms, and then the company turns to its Anthropic account team to learn what remains to be done. That two-part sequence is how an approved company begins setting up Enterprise Frontier Safeguards (EFS) for its customers when it runs on Claude Platform on AWS or on Claude Models on Google Cloud (Anthropic managed). Terms acceptance comes ahead of the conversation with the account team on both platforms.